# Four kinds of iteration entry, compared

The `iterations` field of `BetaUsage`, the usage object of the Claude beta Messages API, is a `BetaIterationsUsage` or null. It breaks token usage down per iteration: every entry is one sampling iteration with its own input and output token counts and cache statistics, and `type` tells the entries apart.

| Entry | What it measures |
|---|---|
| `BetaMessageIterationUsage` | A model sampling iteration |
| `BetaCompactionIterationUsage` | A compaction iteration |
| `BetaAdvisorMessageIterationUsage` | An advisor sub-inference iteration |
| `BetaFallbackMessageIterationUsage` | The fallback-model attempt of a server-side fallback request |

Message entries cover cases such as the turns of a server-side tool use loop. A developer uses them in two ways: to follow token accumulation across those loops, and to work out the context window size from the final `message` entry.

Compaction entries belong to the server-side request that summarizes a context being closed. They differ from what the top of the usage object shows, because their tokens are left out of the top-level `usage` fields.

Fallback entries double as a signal. If one is present in `usage.iterations`, a fallback model served the response. The type replaces `message` only for the iteration that completed the returned message on a fallback hop. A hop that declined produces `message` entries, and so do the earlier tool-loop iterations of the hop that ended up serving. A fallback-served turn therefore ends with the fallback entry, and any declined hop or earlier tool-loop iterations appear under the ordinary `message` type.